**I'm only a "user" in our organization, but a Workspace Limited Developer in one workspace. Can I apply agent changes with my login?**

Your role qualifies as long as the login acts in that workspace. When the Anthropic Terraform provider authenticates to the Claude API with a login, it acts with your own role. Creating, changing or destroying agents, deployments, vaults, vault credentials or environments for Claude Managed Agents requires at least a developer role. You can hold it in the organization or in the workspace the login acts in, and Workspace Limited Developer counts there.

With only a lower role, such as user or billing, those resources are readable, but the API refuses the changes. The login also needs its default scopes.